**What does setting the server memory limit to `4Gi` do in self-hosted Claude Managed Agents 0.20.0, and when would I choose it?**

It keeps the old limits on memory and on session size. You'd choose it on Kubernetes when a quota or policy caps memory and you don't want to allow 6 GiB for each server. Those are your two options under a cap, and if you take neither, the server doesn't start.

The setting is `server.resources.limits.memory`. It's a chart value, so it goes outside `server.config` in the new release's server values file:

```yaml
server:
  resources:
    limits:
      memory: 4Gi
```

If you can raise the quota or relax the policy to 6 GiB per server, you don't need this setting.